**"Late result" just means "final result," right?**

They describe different things. Results for async tools on the Claude Messages API are sorted along two separate lines. One is timing: the first result sits in the `user` message right after the call, and a late result is any later one for the same call. The other is effect: a running result is a `tool_result` block with `status: "running"` and leaves the call open, while a final result is any other `tool_result` block and ends it. A late result can therefore be either kind. A late running result is a progress update, and a late final result delivers the outcome. When the first result is a running one, the call is an async call.